Lists such as `match.methods` aren't merged during a Claude Tag domain entry update. The Claude Tag API, a beta for Claude Enterprise organizations, stores exactly the list you send in place of the old one. Consider an entry that allows Claude's requests to a host with `GET`, `HEAD`, and `OPTIONS`. Sending this leaves `OPTIONS` out of the entry:

```python
match={"methods": ["GET", "HEAD"]}
```

Repeat every value that should survive. A field that's absent from the request altogether is unaffected.